Between meetings, a regional seller types a quick request to put everyone who viewed the pricing page into an outreach flow, and expects it to start at once. Under the contact-actions skill in the Common Room plugin, Claude must not run any action until the seller approves it.

A single approval covers the whole run: the audience (or its count and filter), the action, the destination, the sender and any edited messages. The request also states what can't be undone for that destination. The skill's example reads:

> "Enroll 214 contacts in **Pricing Intent — Q4** (Outreach), sending from jane@acme.com. This sends real emails on the sequence's schedule. Go ahead?"

The seller sees who, where, from whom and with what consequence in one message, and Claude waits for a yes.